The `-f, --force` flag of `claude plugin tag`, Claude Code's command for tagging a plugin release in git, skips two checks: the one for a dirty working tree and the one for a tag that already exists. Normally the command exits `1` and prints the reason whenever it can't tag safely. Those two conditions are common reasons, and a third is that neither `plugin.json` nor the marketplace entry has a `version`.

```bash
claude plugin tag plugins/formatter --force
```